A codebase may construct Anthropic TypeScript clients in several modules, none of which mention tracing. Those constructors can stay as they are. When startup code has already registered an OpenTelemetry tracer provider globally with `trace.setGlobalTracerProvider(provider)`, a request like the one below is traced even though the client received no `openTelemetry` option.

```typescript
const client = new Anthropic();
await client.messages.create({ model: "claude-opus-5-6", max_tokens: 1024, messages });
```

Here `messages` is the conversation array for the request.